Comparing two companies produces a lot of raw search results, which can swamp an agent that runs every search itself. In the Agent SDK workshop's Python briefing demo on `claude-sonnet-4-6`, the main agent can instead launch researchers for each company in parallel and combine what they report. A simple briefing request is different: its quality may look much the same as with tools alone. The Claude Agent SDK feature behind this pattern is sub-agents, invoked with the `Task` tool, and complex requests are where their benefit shows.